**Q: A colleague told me I can't give the Schwab transactions tool just a start date. Is she right?**

She is. `schwab-as-list-transactions` refuses `filterStartDate` when `filterEndDate` is missing, and it equally refuses `filterEndDate` without `filterStartDate`. A transactions window takes both dates.

The Schwab read rules in Anthropic's Claude for Financial Advisors plugin give Claude two valid choices: supply both dates to set the window, or supply neither and get the tool's default window. This differs from Schwab alert and status-feed queries, where the same rules say to leave the end date out because it defaults to now.